# How to style a deck with theme-factory

The theme-factory skill, published in Anthropic's anthropics/skills repository on GitHub, gives Claude instructions for putting a color and font theme on a slide deck or another artifact. The procedure relies on two resources: `theme-showcase.pdf`, which shows all 10 pre-set themes visually, and the `themes/` directory, where each theme's full specification is kept in a file.

**Get a decision from the user**

1. Display `theme-showcase.pdf` so the user can see the available themes. The skill says not to make any modifications to this file; it is shown only for viewing.
2. Ask which theme should go on the deck.
3. Wait until the user explicitly confirms a choice.
4. Apply the colors and fonts of the chosen theme to the deck or artifact.

**Carry out the styling**

After the selection, the skill sets out four tasks for Claude:

1. Read the file in `themes/` that corresponds to the selected theme.
2. Use the colors and fonts it specifies consistently throughout the deck.
3. Ensure proper contrast and readability.
4. Maintain the theme's visual identity across all slides.

**If no existing theme works**

Claude is told to create a custom theme similar to the pre-set ones. It picks appropriate colors and fonts using any basic description provided, and it gives the result a similar name that describes what the font and color combination represents. The new theme is shown for review and verification first, and only afterward is it applied in the way described above.